**Q: Why does Claude Code Action bother holding back inline comments and sorting them? It looks like an extra step for no reason.**

The step exists to prevent test comments made by subagents from reaching pull requests. When a call to `mcp__github_inline_comment__create_inline_comment`, the tool that creates inline comments, leaves out `confirmed: true`, Claude Code Action buffers the comment and classifies it once the session has ended. Real review comments go through to the pull request, while test or probe comments are filtered out, so a subagent's trial comment stays off the PR.

A call that includes `confirmed: true` skips the wait and is posted immediately. The filtering also has an exception: with a custom `ANTHROPIC_BASE_URL`, buffered comments are posted without being classified.